**Q: I've had plans where the teacher copy lists an organizer that never made it onto the handout. How does the `k12-lesson-differentiation` skill try to keep those matched for social studies?**

Anthropic's skill tells Claude to write the Worksheet tasks row of the Tier Design table last. For each tier, Claude is to read the final worksheet top to bottom and name every printed task in order, in at most 40 words per cell. That covers tasks with their printed scaffolds, tier-only add-ons, the exit ticket, the "If you finish early" anchor task and the Reflect prompt. The skill's example is "Source A read (annotation guide), Sourcing organizer, Claim paragraph".

A cell lists items without restating their text. It names nothing unprinted, which rules out "on request" supports and dropped organizers, and it never copies another tier's cell.